Halfway through a long afternoon of querying a company database from Claude Code, a data analyst named Arturo Baker loses his tools. The MCP server that supplied them had dropped its connection, and on another day the same server's sign-in had simply run out. Both times he wanted to know what had happened and where to go to fix it.

Claude Code 2.1.273 addressed both cases. When an MCP server disconnects mid-session and automatic reconnection gives up, that release added a notification pointing the user at `/mcp`. For the expired sign-in, it improved the error shown when an MCP server's sign-in lapses mid-session so that the message says how to re-authenticate, again through `/mcp`. In either situation Arturo's next step is to type this in the session:

```
/mcp
```